A support chatbot for home appliances has already uploaded a dishwasher manual to Claude Platform from its Java server. The developer now holds an ID for the manual and is unsure how to bring the document into the message when a customer asks about an error code.

An upload made with the Claude Files API is referenced through a document block, a piece of message content that points to a document. In the Anthropic Java SDK the class is `DocumentBlockParam`, and its `fileSource` method takes the file's ID:

```java
FileMetadata meta = client.files().upload(
    FileUploadParams.builder()
        .file(Paths.get("/path/to/doc.pdf"))
        .build());

DocumentBlockParam doc = DocumentBlockParam.builder()
    .fileSource(meta.id())
    .build();
```

Here `meta.id()` is the ID from the returned `FileMetadata`, and `doc` is what refers to the manual in the message. The `client.files()` call requires SDK 2.56.0 or later, with no beta header.